An illustrator distrusts business leaders who praise AI, and she wants to know whether anyone whose customers are creators ever admitted to doubts before adopting it.

Sahil Lavingia, founder and CEO of Gumroad, did. Gumroad is an e-commerce platform where creators sell digital products directly to their audience, and Anthropic's case study on the company says Lavingia approached AI cautiously. In his words, "I was concerned about its potential impact on creative industries."

His view shifted after he discovered Claude's capabilities. "Seeing how Claude enhances productivity without replacing human creativity changed my perspective," he said. He added, "I realized AI could be a powerful tool for creators and our team." These statements are Lavingia's personal account of how his thinking changed.